**Which MCP features a new implementation should avoid**

Anyone starting a new Model Context Protocol (MCP) implementation against specification revision 2026-07-28 has six features that it SHOULD NOT adopt. One is a transport, HTTP+SSE. Another is a pair of values, `"thisServer"` and `"allServers"`, for the `includeContext` field of Sampling. The other four are Dynamic Client Registration, Logging, Roots and Sampling itself. All six are still part of the specification but scheduled for removal, and together they make up the list of Deprecated features at that revision.